# Code review: a per-project usage report

A teammate at a Claude Enterprise organization wants to rank one team's members by activity in a claude.ai project, using the Claude API's List User Activity endpoint with a `read:analytics` key. The submitted request:

```
GET /v1/organizations/analytics/users?date=2026-03-10&filter[]=project_id:{project}&filter[]=rbac_group_id:{group}&order_by=cowork_metrics.message_count
```

**Comment 1: incompatible filters.** A `project_id` filter cannot be combined with an `rbac_group_id` filter, nor with `group_by[]`. Drop the group filter. To name specific people, filter on `user_id`, which takes tagged ids (`user_...`). The project value must be a tagged id too (`claude_proj_...`).

**Comment 2: unsupported sort.** With a `project_id` filter, `order_by` supports only three metrics: `chat_metrics.message_count`, `chat_cowork_unified_metrics.chat.message_count` and `last_activity_date`. The second works only where Chat and Cowork unified is available, and the third needs `starting_date`, which this single-day request does not send.

**Comment 3: the report reads only `chat_metrics`.** That will undercount. On any day a member sent a chat message in Chat and Cowork unified, all of that member's project activity for the day is counted in `chat_cowork_unified_metrics.chat` instead of `chat_metrics`. Show both objects, and note that ranking by one of them ignores activity counted in the other.

**Comment 4: remove the sessions column.** The filter limits each row to the member's claude.ai chat activity in the project. Sessions are not measured per project, so every count in `chat_cowork_unified_metrics.sessions` is 0.

Revised request:

```
GET /v1/organizations/analytics/users?date=2026-03-10&filter[]=project_id:{project}&order_by=chat_metrics.message_count
```